An organization holding Specialized Access in Anthropic's Cyber Verification Program needs a documented process for what it does when it suspects that its grant has been compromised or misused, and it must keep maintaining that process. This obligation is called Incident Procedure in the program's security requirements. One exception concerns government entities: a FISMA Authority to Operate with an annual independent Inspector General assessment against NIST SP 800-53, or an equivalent national scheme, counts as meeting it.